**A siege run in order: what the orchestrating session does at each stage**

This timeline follows `/math-proof:siege`, the multi-agent skill of the math-proof plugin for Claude Code. DIR stands for the run directory.

**Before round 1.** Claude checks its agent list for the judge, worker and deep-worker sub-agents. If any one is listed under neither its bare name nor its plugin-scoped name, the run stops here, and the user is told to check in `/plugin` that math-proof is installed and enabled, restart Claude Code, and repeat the same `/math-proof:siege` line. During setup Claude also reads DIR/problem.md.

**At every judge step.** Each `math-proof-judge` launch gets its brief followed by the full text of DIR/problem.md, copied character for character from what was read. This copy is for reference; the file stays authoritative, and the judge must not copy the problem into query files.

**During the rounds.** The orchestrator keeps state.md and index.md. It never writes or edits queries, answers, summaries, ledger files, notes.md or proof.md. When the judge raises the goal to a more significant statement, the proved result goes to result-so-far.md by copying only.

**In the proof tail.** After the rounds end, the extra-query waves, the commit wave and r3_verify need workers. They run as `math-proof-worker-deep` when a wave ran in round ESC_ROUND or later (R ≥ ESC_ROUND in state.md), where ESC_ROUND is the round at which round waves switch to the deep worker. If no wave ran that late, they run as `math-proof-worker`. Where a fallback r3_verify.md is needed, the orchestrator builds it by concatenation, and it moves files, as in the r3_verify.first renames, only where a step says so.